The webhook envelope in Claude Managed Agents is the outer JSON object of each notification Anthropic POSTs to a registered HTTPS endpoint. It has four top-level fields. `type` holds the value `"event"`, `id` identifies the event, `created_at` is a timestamp, and `data` is a nested object with the event type and resource IDs.

```json
{
  "type": "event",
  "id": "whe_9d5c1f7e...",
  "created_at": "2026-03-18T14:05:22Z",
  "data": {
    "type": "session.status_idled",
    "id": "session_01XYZ...",
    "session_id": "session_01XYZ...",
    "organization_id": "8a3d2f1e-...",
    "workspace_id": "c7b0e4d9-..."
  }
}
```